**Mid-session challenges in the MCP Inspector: who retries**

A mid-session challenge in the MCP Inspector is an MCP server refusing a single request during an open session, with a `401` or a `403 insufficient_scope`. What follows re-authorization depends on the client. The Inspector's CLI retries the refused request automatically. The web client does not: it asks the user to retry the action.